**What goes into the spent figure behind `remaining`**

`remaining` in a Claude task budget is `total` minus a spent-token figure that the client maintains after compacting its own history. That figure covers the usage of every message removed from the history so far, across all compactions. It excludes whatever is still in the messages being sent, and an added summary is one of those exclusions, because the server counts tokens that are present by itself. Task budgets are a Claude API beta enabled by `task-budgets-2026-03-13`.